**Noting what changed, where, and whether to trust it**

After a hill-climbing round on a Claude-powered app (`/claude-api hillclimb`), three short notes can accompany the variant in the report. What was changed, such as "Enable web_search tool", goes in `description`. Which part was touched goes in `target`, limited to `system_prompt`, `skill`, `tools` or `code`. A reason for doubt, such as "val lift not replicated on a second seed", goes in `suspicious`. None is mandatory. Aggregate statistics stay out, since the report recomputes them from `results.jsonl`. The file carrying these notes is the variant's `summary.json`.